**Q: I'm comparing marketplace plugins and like to see what each one exposes. Which tools come with Norton's plugin for Claude?**

The Norton plugin's listing in the Claude marketplace names seven tools:

- `cybersafety_scam_check`
- `cybersafety_threat_advisor`
- `product_kb_support`
- `message`
- `email`
- `troubleshooting`
- `recommendations`

Two of the names, `cybersafety_scam_check` and `cybersafety_threat_advisor`, share the `cybersafety_` prefix. The last four (`message`, `email`, `troubleshooting` and `recommendations`) are single words. For context when comparing, Norton describes the plugin as a whole as real-time, AI-powered scam detection for conversations with Claude, backed by the Norton Genie AI assistant.